`MCP_PROTOCOL_NEGOTIATION`, when left unset, allows Claude Code to pause one part of its protocol negotiation with a stdio MCP (Model Context Protocol) server. On the v2 client runtime outside compatibility mode, Claude Code asks servers whether they support protocol revision 2026-07-28. With the environment variable unset, it can skip asking a stdio server about that revision for 7 days, for example after the server exits when asked.